**Q: New to this API. How do I narrow our Claude Enterprise cost report to just Claude Code and the Slack app?**

Use the `products[]` filter of `GET /v1/organizations/analytics/cost_report`, the legacy cost report that needs a Claude Enterprise plan and an API key with the `read:analytics` scope. Left out, it includes all products. The accepted values are `chat`, `chat_cowork_unified`, `claude-tag`, `claude_code`, `claude_design`, `claude_in_chrome`, `claude_meetings`, `cowork`, `office_agent` and `science`.

Claude in Slack is Claude Tag, and its value takes a hyphen, `claude-tag`, while `claude_code` takes an underscore. To see each product's cost separately, add `group_by[]=product`:

```http
GET /v1/organizations/analytics/cost_report?starting_at=2026-03-01T00:00:00Z&products[]=claude_code&products[]=claude-tag&group_by[]=product
```